**Q: How do I let people share skills with each other under the HIPAA configuration? I'm an Owner on a HIPAA-ready Claude Enterprise plan, and some members want to share with a group.**

Two settings handle this, both in the "Policy" tab of Organization settings > Plugins & skills. While the HIPAA configuration is applied to Claude Code (local mode) and Cowork (local mode), sharing a skill with one member or with the whole organization is off until an Owner turns on skill sharing. Sharing with a group has its own switch, named Share with groups, which also starts off. Anthropic's Business Associate Agreement (BAA) covers neither kind of skill sharing, even after you enable it.